**Everything is set up as recommended, and a report still went missing**

Even a carefully built async tool loop on the Claude API can miss one of Claude's reports. Claude can still write text and follow it with a `wait` call, and text in that position doesn't always come back as a `text` block. Two measures make delivery more likely without guaranteeing it. One is a send-to-user tool that Claude calls to message the user. The other is the recommended text for answering a wait call, which does less on Claude Fable 5 than it does on the other models.